**Where does the Claude Console get the values for my S3 setup file when I script the setup?**

From your registration. When you use the Admin API for Enterprise Frontier Safeguards (EFS, in beta) customer-owned storage on Amazon S3, you register the bucket to tell Anthropic which one you plan to use. The request carries the AWS account ID, bucket name and region, and the Claude Console fills in your setup file with the details that you registered. The bucket doesn't have to exist at that point, since registration is allowed ahead of creation. One step stays outside the API: although most of the setup can be scripted, the setup file itself comes from the Claude Console, where an Organization Admin gets it.